Marcus maintains the gateway that his university's Claude Desktop third-party (3P) deployment talks to. In the logs he sees requests carrying an unfamiliar dated value, an HTTP 400 from the gateway, and then a second request that succeeds. Nobody has reported an error.

He is watching tool search, the feature behind the `toolSearchEnabled` key (since version 1.21459.0), which loads MCP tool definitions only when Claude needs them. It is on for a gateway unless the key is `false`. To use it, Claude sends a beta, and the name depends on the provider:

- Foundry: `advanced-tool-use-2025-11-20`
- Everywhere else: `tool-search-tool-2025-10-19`

When the beta is refused with HTTP 400 or 422, Claude retries without tool search, which explains the second request. For the retried request the context saving is lost, so Marcus needs his gateway to accept `tool-search-tool-2025-10-19` if he wants tool search to work.